**Can I stop messages from my other Claude Code sessions from reaching Claude?**

*I run several Claude Code sessions at once, and one sometimes messages another. Is there a switch for what the receiving session does with those?*

Yes, the setting is `crossSessionInbound` in a Claude Code settings file. It decides how a session treats incoming messages, such as a `SendMessage` message sent by another session. Three string values are accepted:

- `"accept"`: the message is delivered to Claude.
- `"hold"`: you see a notice about the message, but it isn't delivered.
- `"refuse"`: Claude Code discards the message.

The key has no value by default. While it stays unset, Claude Code decides what to do with each message individually.